# User profiles on Claude Platform: what they are and how attribution works

A business that builds on the Claude API often serves many end customers from one organization. User profiles give Anthropic a way to separate that traffic: the requests made for one end customer can be told apart from the requests made for the others and from the business's own usage. A safety enforcement action, such as a restriction or a ban, can then land on a single user profile instead of the whole organization. Neither creating nor using a user profile requires you to hand Anthropic identifying information about the end customer.

Attribution, meaning the link between a request and the end customer it was made for, takes four steps in the code that serves those customers:

1. Call `POST /v1/user_profiles` once for each end customer.
2. Keep the ID that comes back. It is opaque and starts with `uprof_`.
3. Send that ID on every request made for the customer.
4. Check that the customer's requests do carry it.

The unit is the end customer, and each one gets exactly one user profile. When the customer is a company with forty employees using your service, the company has one user profile, not forty, and the same `uprof_` ID goes on requests made for any of those employees.

Teams that reach Claude through a cloud platform have one thing to settle first. The cloud platform determines which organization holds the user profiles and how their IDs are sent, so find out how yours handles both before you create the first user profile.